Daniel is writing a one-page cheat sheet for engineers joining his payments rotation. He wants a list of the separate jobs @Claude can do during oncall and the name of each.

Anthropic's claude-tag-oncall plugin for Claude Tag (@Claude in Slack) contains six named skills. `oncall-init` handles oncall setup for a team. `incident-init` handles setup in a new incident channel. `incident-investigate` does investigation. `incident-sitrep` posts status updates, called situation reports, while an incident is live. `incident-postmortem` writes the postmortem once it is over. `oncall-handoff` runs the handoff at rotation change.

Daniel should not list alerts monitoring or ticket triage as skills of their own. Both are parts of `incident-investigate`: one sorts alert feeds, the other handles customer problems that a person reports.